The `admin` profile reaches further than the shell where you created it. Signing in to a Claude Console organization with `ant auth login --profile admin --admin` makes it the active profile of the Claude Platform `ant` CLI, and your other shells use the active profile too. Clients there that rely on it, the `ant` CLI among them, can run as an admin until you switch back. The companion commands `unset ANTHROPIC_API_KEY` and the `export` of `ANTHROPIC_AUTH_TOKEN` are narrower: they affect only the shell that ran them.